Out of habit, Noor hits Cmd+K to tidy her terminal while Claude Code is open. Afterward part of the interface is blank, and she has been quitting and restarting to get it back.

A restart is unnecessary from Claude Code 2.1.83, released March 25, 2026. That version made `Ctrl+L` clear the screen and force a full redraw, and it named this exact case as the use: recovering when Cmd+K leaves the UI partially blank. Noor presses `Ctrl+L` and the interface is drawn again.

Clearing the screen is a different action from deleting a half-typed prompt. For that, the 2.1.83 release pointed to `Ctrl+U` or double-Esc (pressing Esc twice) as the ways to clear prompt input. Noor uses `Ctrl+L` for a broken display and `Ctrl+U` for text she wants to discard.